**`--agent` and its Claude Desktop equivalent**

The Claude Code CLI flag `--agent` has a counterpart in the Code tab of Claude Desktop. In a new local session, type `@` and select a user-level subagent. The whole session then runs with that subagent's system prompt and tool restrictions. The model is set separately: the session runs on whichever model is chosen in the model picker, in the row under the prompt box.